An architecture studio's estimating assistant lives on Microsoft Foundry (hosted on Azure). Staff ask for quick unit conversions one minute and multistep material calculations the next. The developer wants an Opus model that spends reasoning only on the calculations, and assumed Claude Opus 5.6 would be the pick.

The feature is adaptive thinking: Claude determines for each request whether to think and for how long, without a token budget. On Microsoft Foundry (hosted on Azure), three Opus models are listed for it through the Messages API: Claude Opus 5.5, Claude Opus 5, and Claude Opus 4.8. Claude Opus 5.6, 4.7, and 4.6 are missing from the Azure-hosted list, although they appear for Microsoft Foundry (hosted on Anthropic). Choose one of the three and send:

```json
{
  "thinking": {"type": "adaptive"}
}
```